Listing your workspaces is the diagnostic request for a `404` with no error code from the Claude Tag API (beta, Claude Enterprise only). Send it unfiltered, with the key and headers of the failed call, and read its status:

* `200`: an ID in the failed request's path, body, or query wasn't found, isn't your organization's, or names an Enterprise Grid workspace that isn't set up yet.
* `404`: the beta header is missing, or the API isn't enabled for your organization.
* Anything else: fix that error first.